**Live output from the Ruby SDK's tool runner**

*I thought the auto-looping tool runner in Anthropic's Ruby SDK could only give me finished messages, so real-time output meant writing my own loop. Is there a way to watch replies as they arrive?*

There is, and no custom loop is needed. The beta tool runner (`client.beta.messages.tool_runner`) has `#each_streaming`, which lets you see text and tool calls as they happen. It yields a stream to your block. Iterate over the stream's events for incremental output, then call `accumulated_text` for the text blocks joined together:

```ruby
runner.each_streaming do |stream|
  stream.each { |event| print(event.text) if event.respond_to?(:text) }
  puts "\nFinal: #{stream.accumulated_text}"
end
```

Here `respond_to?(:text)` limits printing to the events that carry text.